**Warning for `client.beta.sessions.events.tool_runner`: stay on the latest SDK**

`client.beta.sessions.events.tool_runner` builds the session tool runner, which is supposed to execute the allowed custom tool calls of a Claude Managed Agents session and send their results. An older version of this runner can run a custom tool call even though the call was denied. The remedy is to use the latest release of the Anthropic Python SDK, the `anthropic` package, in any application that hands its custom tools to the runner.